**I have a pile of MCP servers in Claude Code. Can I choose whether their tool definitions all load at the start or only get pulled in later?**

Yes, through the `ENABLE_TOOL_SEARCH` environment variable, which governs MCP tool search. It accepts these values:

- Unset or `true`: Claude Code defers MCP tools, apart from certain cases that keep tool search off.
- `false`: every tool is loaded upfront.
- `auto`: tool search switches on when the tool definitions reach 10% of the context window.
- `auto:N`: the same behavior with your own percentage as the threshold.

To have tool search start at 5% of the context window:

```bash
export ENABLE_TOOL_SEARCH=auto:5
claude
```